**I keep seeing Mintlify mentioned as something you can add to Claude. What is it for?**

Mintlify appears in the Claude marketplace as a connector, and its tagline reads "Search, read, and edit your documentation". Adding it links Mintlify to Claude. The stated purpose is to let you keep your documentation accurate and up to date without leaving your conversations, so the documentation work happens in the chat you already have open with Claude. The marketplace listing offers an "Add to Claude" button for setting up the connection.